Bad news arrives on the last day of a cost project for a shipping-delay email writer built on Claude: the final check of the new model, effort level and prompt together missed its quality bar. The developer is tempted to study that run's failures, adjust the prompt to fix them, and rerun until it passes.

That final check is the joint confirm of an eval-driven cost-reduction search, and its gates are the criteria the combined configuration must pass. The overall stopping rule has two outcomes. When the joint confirm passes its gates, the configuration ships. When it fails, the developer reports the best gated configuration honestly and does not re-search on the confirm data.

Here he leaves the prompt alone and writes up what happened: the combined setup failed its confirm, and the best configuration that cleared its gates is the result, with its measured cost and quality.